Completing the **Request higher limits** form for Claude Models on Google Cloud (Anthropic managed) means filling in all of its fields, although the numbers may be rough estimates. **Expected monthly spend** accepts a whole number of US dollars. The **Input** and **Output** values under **Peak tokens per minute** apply to each model chosen in **Which models?**. When one model needs other figures, write them in **What are you building, and why do you need higher limits?**.